User deletion in claude.ai does not make a chat return 404 in the Claude Compliance API. The chat stays listed and readable, its `deleted_at` field is populated, and its message content is absent. Files attached to the chat are usually deleted at the same time, with some exceptions. Those files get no `claude_file_deleted` activity in the Activity Feed, so a reconciliation of missing files should also search for the chat's `claude_chat_deleted` activity.